`provider_config` is the required body parameter of the Claude API endpoint `POST /v1/organizations/external_keys`, which creates an external key config for the caller's organization. It carries the KMS provider identity and auth coordinates. Its `type` field picks one of three providers: `"aws"` for AWS KMS, `"gcp"` for Google Cloud KMS, or `"azure"` for Azure Key Vault. The remaining fields depend on that choice, as in this AWS body:

```json
{
  "provider_config": {
    "kms_arn": "arn:aws:kms:us-east-1:111122223333:key/abcd1234-5678-90ab-cdef-000011112222",
    "type": "aws"
  }
}
```